A hotel management assistant can do everything from reassigning rooms to ordering linen, and each action is a separate tool. To keep requests manageable, the developer wrote a keyword filter that guesses which tools to send. The app calls Amazon Bedrock's `bedrock-runtime` endpoint through the Converse API.

Tool search, a server-side tool, is the Claude Platform feature for finding the right tool in a large set. It is generally available on the first-party Claude API, Claude Platform on AWS, Bedrock, Google Cloud Vertex AI and Microsoft Foundry.

On `bedrock-runtime`, though, tool search works through the InvokeModel API only, not Converse. The developer has to move these calls from Converse to InvokeModel before retiring the keyword filter. The limit is relevant to Claude Fable 5.2 and Claude Mythos 5.2 in particular, because Bedrock serves them only on `bedrock-runtime`.